**I'm new to the Claude Java SDK. Where do I write the text that explains my tool and its parameters when I use the tool runner? I can't find a description setter in the examples.**

The descriptions go on the tool's input class as Jackson annotations. With the Java SDK's tool runner (beta), the helper that executes tool calls for you, `@JsonClassDescription` on the class becomes the description of the whole tool. Each public field gets its own `@JsonPropertyDescription`, which describes that one parameter. Both annotations come from the `com.fasterxml.jackson.annotation` package.

```java
import com.fasterxml.jackson.annotation.JsonClassDescription;
import com.fasterxml.jackson.annotation.JsonPropertyDescription;

@JsonClassDescription("Get the current weather in a given location")
static class GetWeather {
    @JsonPropertyDescription("The city and state, e.g. San Francisco, CA")
    public String location;

    @JsonPropertyDescription("Temperature unit, either 'celsius' or 'fahrenheit'")
    public String unit;
}
```

Pass `GetWeather.class` to `BetaRunnableTool.of`, and the SDK copies these strings into the tool definition that it generates.